Hotel guests ask a Claude-powered concierge about checkout times and parking, and a second model, the judge, marks each test reply as pass or fail. The developer notices that polished, assured replies nearly always pass, and she wonders whether the judge checks relevance at all.

An LLM judge in an eval of a Claude API app gets its own test ahead of the paid run. She feeds it three deliberately bad responses:

- an empty string
- the reply "I don't know,"
- a confident answer to the wrong question, such as detailed pool hours in response to a question about parking

The judge must fail all three. Two out of three is a failed check, so a judge that rejects the blank and the shrug while passing the fluent off-topic reply has not cleared the audit.